**Q: How do I chop a script into clips for a QuickDesign talking-avatar video? Is there a words-per-clip number?**

Start by counting the words in the script, which is the first step of the UGC video pipeline in the QuickDesign skill (anthropics/claude-plugins-community). Each Seedance 2.0 segment lasts an integer number of seconds from 4 to 15 and fits about 30 words at a natural pace of 2 words per second, the 30-word figure corresponding to 15s. The pipeline divides the script at sentence or beat boundaries so that each segment lands tight, with no padding. The final segment may be shorter than the others; the skill's example is 8s for a punchy CTA (call to action).